**Q: Security wants attestation events in the SIEM next sprint. How much work should I estimate, given that our Compliance API connector already consumes the full Activity Feed?**

Scope it as two items, because a full-feed connector already receives Security posture activities as long as no `activity_types[]` filter excludes `org_security_control_attestation_updated`.

The first item is tolerance for the unfamiliar: confirm that the handler passes through any `type` or field value it doesn't recognize.

The second is late arrivals. These activities can become queryable with a `created_at` already in the past, so a connector that only requests newer activities misses them. Add a 4-hour look-back re-read on every run and a 15-day re-read once a day. Since those windows overlap previous runs, the connector also has to skip any activity `id` it has already stored.